# Code review: a content filter's refusal in an LLM gateway for Claude Desktop on 3P

The change under review makes the gateway's content filter answer `400`, set `x-should-retry: false`, and return this body:

```json
{
  "type": "error",
  "error": {
    "type": "invalid_request_error",
    "message": "Account numbers can't be sent to Claude."
  }
}
```

The filter inspects only the newest message.

**Comment 1: the refusal has no error code.** Claude Desktop 18.19841.1 or later sees a `400` with nothing but gateway text. On any model, when the refused request carries thinking blocks, the session can follow up with two more requests, one unchanged and then one without the earlier thinking blocks. `x-should-retry: false` does not prevent this. Both requests reach the gateway, and a refusal at a later message can trigger another pair.

Add `dlp_request_denied` in `error.details.error_code` and keep the status at `400`:

```json
{
  "type": "error",
  "error": {
    "type": "invalid_request_error",
    "message": "Account numbers can't be sent to Claude.",
    "details": { "error_code": "dlp_request_denied" }
  }
}
```

With this code present, the session does not resend the refused request.

**Comment 2: checking only the newest message is not enough.** A refused message remains in the conversation, so every later request carries it. It leaves only when the user edits it in the Claude tab, selects **Rewind** in Code, or starts a new task or session. Run the filter over the whole conversation in each request.

**Comment 3: keep budgets off this path.** The code is for refusing a message because of what it contains, as under a data loss prevention rule. A user who reaches a budget should get the response for a spend limit instead.